**Two proofs of identity in one Linked billing back end**

A back end that uses Linked billing, the Claude Platform beta in which customers pay for your product's Claude usage through their own Claude organization, talks to two systems and identifies itself to each one separately.

The first system is `auth.claude.com`, Anthropic's authorization server. Requests there rely on *client authentication*, which shows that the request comes from your OAuth app. Your back end sends a client assertion, a short-lived JWT from your identity provider whose `aud` claim exactly equals the **Expected audience** shown on the app's **Client authentication** tab in the Claude Console.

The second system is the Claude API. Here the back end acts as a *service account*, a non-human account in your Claude organization, and what lets it do so is that account's own *federation rule*. The rule and client authentication are separate configurations. The service account you name as the app's operator is the one account able to bill your linked customers.

Two properties of the federation rule deserve attention:

| Property | What to know |
| --- | --- |
| Scope | Leave it at the default, `workspace:developer`. Creating user profiles, checking whether customers are linked, and unlinking them all depend on it. Do not add `org:admin`, which spans the entire Admin API. |
| Audience | A blank audience usually does not match the app's **Expected audience**. |

The second row affects how many tokens you issue. When the rule's audience is blank, plan on two JWTs from your identity provider: one carrying the **Expected audience** for `auth.claude.com`, and another for the federation rule that admits the back end to the Claude API.